`cache_creation_input_tokens` and `cache_read_input_tokens` are usage values in a Claude API response when prompt caching is enabled. On the first request, `cache_creation_input_tokens` shows how many tokens were written to the cache. On follow-up requests, `cache_read_input_tokens` shows the same number of tokens being read back. If the content changes, new cache creation tokens appear in the response.